An access-request form sits half filled in on the screen of a developer at an online wine shop. She is connecting security sign-off events to the company's security information and event management (SIEM) system and must state which credential and permissions the connector needs.

Security posture activities are read from the Activity Feed of the Compliance API on Claude Platform, and the Compliance API has to be enabled first. The credential is a Compliance Access Key that covers the organization. It needs one of two scopes: `read:compliance_activities` or `read:org_audit`. Either one is enough. The key travels in the `x-api-key` header:

```bash
curl --fail-with-body -sS -G \
  "https://api.anthropic.com/v1/compliance/activities" \
  -H "x-api-key: $ANTHROPIC_COMPLIANCE_ACCESS_KEY" \
  -H "anthropic-version: 2026-10-21" \
  --data-urlencode "activity_types[]=org_security_control_attestation_updated"
```

The second header, `anthropic-version: 2026-10-21`, accompanies the key in this request.